**Must `run` return a string, synchronously?**

*Every `betaZodTool` sample I've copied returns one line of text. My tool has to await a chart renderer and hand back a picture. Possible in the Anthropic TypeScript SDK?*

Neither restriction exists. With `betaZodTool`, the beta helper that defines a tool from a Zod schema, `run` can be an `async` function, and it can return an array of content blocks in place of a string. An image block has `type: "image"` and a `source` that holds `type: "base64"`, the encoded `data` and a `media_type`:

```typescript
import { betaZodTool } from "@anthropic-ai/sdk/helpers/beta/zod";
import { z } from "zod";

const chartTool = betaZodTool({
  name: "draw_chart",
  inputSchema: z.object({ metric: z.string() }),
  description: "Draw a chart of a metric",
  run: async (input) => {
    const png = await drawChart(input.metric); // your own function, returns base64
    return [
      { type: "image", source: { type: "base64", data: png, media_type: "image/png" } }
    ];
  }
});
```